In a constrained product approved through Anthropic's Cyber Verification Program, nothing that one Approved End Customer supplies or does may get into a Program Model call made for a different one, or change the Output or deliverable that the other receives. Meeting this standard takes logical separation of more than Inputs, Outputs, files and artifacts: sessions, memory, caches, retrieval indexes, and tool or agent state used with a Program Model are covered too. The Anthropic Cyber Defender Program Requirements call this obligation on Constrained Offerings tenant isolation.